# `mcpScheduledTaskApprovalLifetimeDays` and plugin server approvals

`mcpScheduledTaskApprovalLifetimeDays` changes how scheduled runs in Claude Desktop on 3P treat the **Allow for all tasks** approvals that users save for plugin MCP server tools. Setting the key to any value means scheduled runs don't use those approvals. While it remains unset, an approval extends to scheduled runs with nobody at the computer, and the approval prompt tells the user so.